By habit, Jonas rebuilds every vendor installer into the bank's own package format before sending it to Macs. Next on his list is Claude Desktop, which the bank runs as a third-party (3P) deployment. Analysts with standard accounts are prompted for an administrator's password at each update, because their copies came from an earlier `.pkg`.

For this rollout he needs to skip the rebuild. When the Claude Desktop `.pkg` is deployed over an earlier install, it goes out through the organization's MDM (mobile device management) tool without being repackaged. Jonas downloads it from `https://claude.ai/api/desktop/darwin/universal/pkg/latest/redirect` and hands that file to the MDM as it is.

The other conditions apply as well. The version must be 7.37095.0 or later and at least as new as the app on the Mac, and Claude Desktop must not be running during the deployment.